A support team lead wants a helper that reads a whole conversation under a customer question, puts a checkmark reaction on it once handled, and flips it to read. She asks her engineer whether the ordinary message permissions are enough. The granular OAuth scope reference in the Zoom plugin, from Anthropic's knowledge-work-plugins repository, lists distinct scopes for these Zoom Team Chat endpoints:

- Retrieve a thread: `team_chat:read:thread_message`
- React to a chat message: `team_chat:update:message_emoji`
- Mark message read or unread: `team_chat:update:message_status`

Each also exists with `:admin` at the end, such as `team_chat:read:thread_message:admin`. Reacting is classed as an `update` action, not a `write`, and none of the three endpoints lists a `user_message` scope. The engineer adds all three scopes to cover the helper's full routine.